**Flashcards: the browser state report in both SDKs**

Scope: custom drivers for Claude's browser use tool, built on `BetaAbstractBrowserToolset20260801`, in beta in Anthropic's Python and TypeScript SDKs. `backend` means your wrapper around a browser automation library.

**Card 1. Which drivers need a state report?**
All of them. It lists every open tab and what changed since the previous report.

**Card 2. Where does the report go in Python, and where in TypeScript?**
Python overrides the `_browser_state` method and returns a `BetaBrowserState`. TypeScript passes a `browserState` function as a constructor option:

```typescript
super({
  ...options,
  browserState: () => ({
    tabs: backend.tabs().map((tab) => ({
      tab_id: tab.id,
      title: tab.title,
      url: tab.url,
      active: tab.id === backend.active
    })),
    state_changes: backend.drainChanges()
  })
});
```

**Card 3. What fills the two top-level fields?**
`tabs` is built from `backend.tabs()`. `state_changes` comes from `backend.drainChanges()`, written `backend.drain_changes()` in Python.

**Card 4. Name the fields of one tab entry.**
`tab_id`, `title`, `url` and `active`. The last is computed by comparing the tab's ID with the backend's active tab.

**Card 5. How does Python build that entry?**
With a type imported from `anthropic.types.beta`:

```python
BetaBrowserStateTabEntryParam(
    tab_id=tab.id,
    title=tab.title,
    url=tab.url,
    active=tab.id == self.backend.active,
)
```

**Card 6. Why does the TypeScript report mix naming styles?**
Wire-style names such as `tab_id` and `state_changes` remain snake_case, and so does the member `left_click`. Options and helper fields use camelCase: `browserState`, `urlPolicy`, `runToolsEagerly`, and `mediaType` on a screenshot result. Writing `tabId` or `stateChanges` in the report is the mistake to watch for.